An administrator looking for Claude for M365 credentials on a device has two browser stores to consider. The signed-in user's identity, meaning the credential presented to the model endpoint that the administrator configured, is in local storage. So are Microsoft Entra ID tokens saved by Microsoft's sign-in library, one example being Claude for Outlook's token for Microsoft Graph calls. Connector tokens are separate: every deployment-configured connector that the user authorized has an access token, and a refresh token if one was issued, in the store named `claude-mcp-gateways`.